**Q: Typo in my filename. Does /math-proof:siege just try to prove the string "problme.md"?**

No. In the math-proof plugin for Claude Code, the siege skill recognizes arguments that can only be a file path: a single line ending in .md, .txt or .tex, or a single token without spaces (once quotes are removed) that contains "/" or "\". If no such file exists, the skill tells Claude to report, in one sentence, the absolute path it looked for, to say that the problem can instead be given in full as text after the command, and to stop. Since "problme.md" is a single line ending in .md, a missing file by that name triggers this message.